Olu leads a platform team whose engineers all work behind one office network. Several times a week, someone's Claude Code session gives up on reading a web page and reports that a safety check was rate-limited. The team's workaround is pasting page text into the prompt by hand.

The check belongs to WebFetch, Claude Code's page-fetching tool, which sends each hostname to `api.anthropic.com` for comparison with Anthropic's domain safety blocklist. Too many checks from one network produce HTTP `429`, and the shared limit can stay exhausted for minutes.

When sessions on a network run into this often, the check can be skipped by setting `skipWebFetchPreflight` to `true` in Claude Code settings:

```json
{
  "skipWebFetchPreflight": true
}
```

Olu should weigh what is being turned off: with this setting on, WebFetch skips the blocklist check that would otherwise run before each fetch.